**How do I make the enrollment link request with curl on AWS? All I have are AWS credentials.**

AWS credentials are what the request uses. On Claude Platform on AWS, you sign the call to the beta User Profiles API's Create Enrollment URL endpoint with SigV4, the AWS request-signing scheme, and include your workspace ID in the `anthropic-workspace-id` header:

```bash
curl https://aws-external-anthropic.$AWS_REGION.api.aws/v1/user_profiles/$USER_PROFILE_ID/enrollment_url \
    -X POST \
    -H 'anthropic-version: 2026-10-21' \
    --aws-sigv4 "aws:amz:$AWS_REGION:aws-external-anthropic" \
    --user "$AWS_ACCESS_KEY_ID:$AWS_SECRET_ACCESS_KEY" \
    -H "x-amz-security-token: $AWS_SESSION_TOKEN" \
    -H "anthropic-workspace-id: $ANTHROPIC_AWS_WORKSPACE_ID"
```

The region appears both in the hostname and in the `--aws-sigv4` value. Set `USER_PROFILE_ID` to the profile's `uprof_...` ID. The response's `url` sends that profile's end customer to the Verification Portal and is valid until `expires_at`.